Enterprise Frontier Safeguards (EFS) is Anthropic's beta Zero Data Retention offering for eligible organizations that use Claude's most capable models. Two platforms have their own path to it. For Claude Models on Google Cloud (Google managed), the organization gets EFS access through its Anthropic account team. For Amazon Bedrock, the organization gets EFS access through AWS.